Two Console-issued credentials are easy to confuse when setting up a self-hosted worker for Managed Agents on Claude Platform on AWS. A Console-generated environment key does not work against the AWS endpoint. An AWS-Console API key is a supported option, and IAM/SigV4 is the other. The setup for these workers also includes a managed policy, and its name is `AnthropicSelfHostedEnvironmentAccess`. Claude Platform on AWS is the Anthropic-operated service that uses AWS IAM for access control.